An SDK call that tries to register or attach your Amazon S3 bucket may fail because the Admin API refused it. In that case the Python, TypeScript, or C# SDK's error text contains the entire response body, and the `ant` CLI prints the same body in full for a refused command. For these Enterprise Frontier Safeguards (EFS, beta) customer-owned storage requests, search that output for the field at the path `error.details.error_code`.